**I'm new to Zoom's APIs. I assumed Zoom Events calls go to the `api.zoom.us/v2` address with some prefix on the path. Did I get that right?**

Yes. According to the Events reference in the partner-built Zoom plugin (part of Anthropic's knowledge-work-plugins repository), the Zoom Events API uses the base URL `https://api.zoom.us/v2`. Its event, file and hub endpoints all begin with the path prefix `/zoom_events`, which comes after the base URL. Three examples show the pattern:

```
GET  https://api.zoom.us/v2/zoom_events/events
POST https://api.zoom.us/v2/zoom_events/files
GET  https://api.zoom.us/v2/zoom_events/hubs
```

The first request lists events, the second uploads an events file, and the third lists hubs.